When CodeRabbit, JetBrains, Resolve AI, and Warp began bundling Claude API expertise into their tools, the component they adopted was not new. It had already appeared in Claude Code, where Anthropic says it was first introduced in March. That component is the claude-api skill, and the four partner integrations came after its debut in Claude Code.